**How do I see which Office accounts have Claude add-in storage on a Windows PC?**

Run the claude-for-msft-365-install plugin's Windows export script with no arguments:

```powershell
.\scripts\export-addin-data.ps1
```

Without arguments it just prints what it found, including the Office account folders that exist on the machine, and it labels each one. That listing is useful when a user's Claude Office add-in history appears to be missing. On Windows the storage path contains the signed-in account, so chats created under another account sit in a different folder, and signing back into that original account makes them reappear without any copying.